**Why a mod test can fail on a noun nobody provides**

When the `$` build in a Claude Code mod test refuses a hook and names a noun that nobody provides, no plugin supplying that noun was loaded. The situation arises when the mod being tested (a plugin driven by a hooks module) calls a noun, meaning a member of the `$` object, that a different mod normally adds. The test has to supply the noun itself, using an inline plugin with an `engine.create` hook that adds it. The mods README in anthropics/claude-code calls this inline plugin a provider.